Fine-grained tool streaming and the 1M token context window both run on `/v1/messages`, the Claude Messages API endpoint, and they share its data handling status. All three, the standard Messages API included, are eligible for zero data retention (ZDR) in both forms Anthropic offers: Legacy ZDR and Enterprise Frontier Safeguards (EFS ZDR, in beta). All three are also eligible for HIPAA readiness. This eligibility belongs to these specific features, and other features that use the same endpoint, such as the code execution tool, have their own ratings.